The Celigo connector for Claude has two tools for EDI (electronic data interchange) and two for storage. The EDI pair is `list_edi_profiles` and `list_edi_transactions`. The storage pair is `get_storage_file_download_url` and `cancel_storage_upload`. All four appear among the tools named in Celigo's listing in the Claude marketplace on claude.com.